Commuters ask a parking-garage chatbot things like "Is level 3 covered?" Since the upgrade to Claude Fable 5.2 these replies feel slow, although the system prompt still says "answer directly without deliberating."

Claude Fable 5.1 usually follows a line like that. In Anthropic's testing, such a line didn't stop Claude Fable 5.2 from thinking at `medium` effort and above, so rewording it more forcefully is the wrong place to start.

The control that fits is the effort parameter, which sets thinking depth. Claude Fable 5.2 supports `low`, `medium`, `high`, `xhigh`, and `max`, and the API default is `high`. When easy requests take too long or cost too much, the developer uses a lower effort level for those turns. Switching thinking off isn't possible on Claude Fable 5.2: `thinking: {"type": "disabled"}` returns a 400 error.